**Q: My understanding is that the Code Modernization plugin leaves our existing source files alone. Is that correct, and where does its output go?**

That is correct. Nothing in the Code Modernization plugin for Claude Code edits your legacy source. Its commands write only to `analysis/<name>/` and `modernized/`, where `<name>` is the short label you chose for the system. There is one exception to those two locations: a build check writes build output wherever your build normally puts it.

Each command also refreshes `analysis/<name>/REPORT.html`. That file is a single page holding everything found so far, and you can open it yourself or share it.